A bench scientist who has spent fifteen years on cell culture has never used an AI tool for research. She can spare only a few minutes between incubations and doubts any training would suit a beginner with that schedule.

AI Fluency for Scientists (beta), a Claude Academy course, is built for working scientists in the life sciences, whether bench, computational or clinical, and it requires no AI experience. It is a structured program of 40 lessons totalling 3 hours. A single lesson runs 2 to 7 minutes, short enough for a gap at the bench, and most lessons are hands-on exercises done in Claude. If she needs proof of training for her records, she should know that the course awards no completion badge.